**Limits of the HIPAA ineligible-feature error**

The 400 `invalid_request_error` that the Claude API returns to HIPAA-enabled organizations for ineligible features is not a complete coverage check. A request that succeeds doesn't prove that the features it used fall under the organization's Business Associate Agreement (BAA). Don't depend on the error to catch uncovered features. Verify coverage in the BAA, the HIPAA Implementation Guide and the feature eligibility table before sending protected health information (PHI).